Could Anthropic's maintenance work permanently destroy an object version in a customer-held Enterprise Frontier Safeguards (EFS) S3 bucket? It could not, since the role it uses has `s3:DeleteObject` for soft deletes and no `s3:DeleteObjectVersion` grant. That role reads, writes and soft-deletes under `slab/`, `media/` and `slab-manifest/`, reads inventory reports under `inventory/`, and has the same rights in each folder under `safeguards-data/`. It can read the bucket's configuration and bucket policy too. In the CloudFormation template it is `anthropic-efs-${RoleDigest}-maintenance`, where RoleDigest is the stack's 20-character value.